**Q: HIPAA on Claude Platform on AWS, yes or no?**

Yes. HIPAA readiness is available on Claude Platform on AWS, where Anthropic is the data processor. It is subject to the requirements documented for HIPAA readiness on that platform, so review those before relying on it.

HIPAA readiness is an arrangement under which data can be retained with safeguards that protect PHI (protected health information). It covers only eligible features: a non-eligible feature stays outside the arrangement even when the request succeeds, so PHI shouldn't be sent through it. Amazon Bedrock is a different case, since the cloud provider is the processor there and its own compliance policies describe the equivalent controls.